A podcast-hosting company has agents drafting show notes on self-hosted Claude Managed Agents, and its server reviews their sessions automatically. The administrator has been multiplying session counts by a guessed price on a sticky note to tell her manager what one round of reviews costs.

She can stop guessing. The feature doing the reviews is risk detection, which works in checks: passes over agent sessions, where each review calls Claude Haiku 5.5. Administrators see a cost figure on the **Risk detection** page, so she opens that page and reads it there.

The figure belongs to the last completed check. If a check is still under way, the number on display is from the one that finished before it. The actual bill for the Claude Haiku 5.5 calls comes from the server's inference provider.